A Pro, Max, or Ultra subscriber might search the claude.ai/code sidebar, the Code tab of the desktop app, the **More** menu, and the **Your library** tabs and still find no way to start a conversation that runs tasks as parallel threads. One possible explanation on those three plans is that Anthropic hasn't yet switched the feature on for the account. The missing entry is **Projects**, the public beta of Claude Code Projects.